`paused_reason.manual` is one of two read-only attributes inside `paused_reason` on the `anthropic_beta_deployment` resource of the Anthropic Terraform provider. The other is `paused_reason.error`, which contains the failed run's error, and `manual` is the alternative to it. The resource's reference page gives `paused_reason.manual` a nested schema heading but lists no fields under it. The resource represents a deployment, meaning a configured instance of an agent, and the provider is in public beta.